**Getting a clean label out of a Claude response**

A classifier needs a bare category name, while a Claude Haiku 5.5 response is a list of content blocks in which a thinking block may come first. The retrieval-augmented (RAG) classifiers in the Claude Cookbook's "Classification with Claude" guide therefore read blocks of type `text` only, split on the opening `<category>` tag and strip whitespace. No closing tag needs removing, because the request names it as a stop sequence. That request is the Anthropic Python SDK's `client.messages.create`, where `prompt` asks for the label in category tags:

```python
client = anthropic.Anthropic(api_key=os.getenv("ANTHROPIC_API_KEY"))
response = client.messages.create(
    messages=[{"role": "user", "content": prompt}],
    stop_sequences=["</category>"],
    max_tokens=4096,
    model="claude-haiku-5-5",
)
text = "".join(b.text for b in response.content if b.type == "text")
label = text.split("<category>")[-1].strip()
```